For an onboarding guide at a chess-coaching platform built on Claude, a developer is filling in a "writes / reads / deletes" line for the `transcripts/` folder of the company's bucket. That Amazon S3 bucket is customer-owned storage for Enterprise Frontier Safeguards (EFS, in beta), and Anthropic works in it through seven IAM roles.

The writer is the role ending in `transcripts`, which puts Transcripts under `transcripts/`. The same role can list their versions and permanently delete them. It is not a reader: it can't read a Transcript, even though it holds both `kms:GenerateDataKey` and `kms:Decrypt` on the bucket's KMS key. The `review` role, which handles Safety Cases, summaries and Safety Notices, can't read a Transcript either. The guide should list neither role under "reads" for this prefix.